**Q: First Swift project with Claude here! My chat app keeps a long conversation going. What do I need to switch on so prompt caching kicks in?**

Nothing. The Claude for Foundation Models Swift package, which is in beta and connects Claude to Apple's Foundation Models framework, applies prompt caching automatically. An ordinary setup is enough:

```swift
let model = ClaudeLanguageModel(name: .sonnet5, auth: .apiKey("YOUR_API_KEY"))
let session = LanguageModelSession(model: model, tools: [FindRestaurantsTool()])
```

`FindRestaurantsTool` stands for one of your own types that conforms to `Tool`; no line mentions caching. The trade-off is that you can't configure the cache TTL or breakpoint placement. Also, `.apiKey` is for development only: anyone can extract the key from a shipped app, so move to App Attest or a proxy before release.